**Q: Looking for `#registry-wg` on Discord to ask about the MCP Registry. Can't find it. Wrong name?**

Yes, the name is different. The Discord channel of the Registry working group of the Model Context Protocol (MCP) is `#registry-dev`. Many MCP working group channels end in `-wg`, but this one ends in `-dev`. The Registry working group builds and maintains the official MCP Registry together with its server metadata ecosystem, so questions about either of those fit there. Radoslav Dimitrov leads the group. The SDK working group's channel, `#general-sdk-dev`, is the other listed one with a `-dev` ending.